**Attributes of `anthropic.sessions.<method>`**

An `anthropic.sessions.<method>` OpenTelemetry span, emitted for Sessions API requests, has the session attributes and two more `string` attributes. `anthropic.session.thread.id` is the ID of the session thread that the method acts on. `anthropic.session.resource.id` is the ID of the session resource acted on, or of the new resource for `anthropic.sessions.resources.add`. When the Anthropic SDK emits the span, it also has the attributes of every SDK span for a request, and the same is true of the SDK's `anthropic.messages.batches.<method>` spans.